**We split work so each model call sees one quarter of a year's reports. In Anthropic's Apple example, did a sub-agent recognize that it only had part of the picture?**

The Q2 one did. In the sample output of the Claude Cookbook recipe "Using Haiku as a sub-agent", the Claude Haiku 5.5 sub-agent that read Apple's Q2 FY2023 statement (quarter ended April 1, 2023) put a "Full-Year Note" in its Document Identification section:

> This document contains only six-month (year-to-date) and quarterly data; it is not a full-year 10-K. Q4 FY2023 figures are not available in this document.

That note sets three limits on the extraction. The data is quarterly and six-month year-to-date only, the file is not a full-year 10-K, and Q4 FY2023 numbers are absent.